An escape-room company wants its puzzle designers to see the strategic hints that a smarter model gives the faster drafting model. The developer already picked the drafting model and assumed any smarter model could be attached afterward.

The feature is the advisor tool (Messages API, beta, header `advisor-tool-2026-03-01`). The drafting model is the executor and the consulted model is the advisor. Two conditions must both hold before the application can read the advice: the advisor returns plaintext, and the executor accepts that advisor as a valid pair. Some executors accept only advisors that return encrypted advice, and with those the designers can't see the hints at all.

So the executor choice should be checked first. A `claude-sonnet-5` executor can use this plaintext advisor:

```json
{
  "type": "advisor_20260301",
  "name": "advisor",
  "model": "claude-opus-4-8"
}
```

The hints then appear in the `text` field of an `advisor_result`.